`AnalyticsSingleDayActivitySummary` is an object in the Claude organization Analytics API. It is the per-day entry in the `/summaries` response. The full endpoint is:

```
GET /v1/organizations/analytics/summaries
```

That endpoint, Get Activity Summaries, returns organization-wide activity summaries for a date range, and an `AnalyticsSingleDayActivitySummary` represents one day in its response.